**Who in our org flips the switch for tagging chats and sessions, and where does it live?**

An owner does it, on the tags page in claude.ai at https://claude.ai/admin-settings/tags. The owner sets the tag's **Chats and sessions** setting to either **Optional** or **Required**. After that, members can tag a chat or session that isn't in a project, for example with `cost_code` set to `CC-4410`. Having a tag configured this way is a prerequisite for a Usage and Cost Analytics API report with chat and session tags, alongside access, a tag key, and an Analytics API key. Such reports are in beta for eligible Claude Enterprise organizations.